Noise, blur, or a flipped orientation makes an image harder to read, and a model trained to use bash and crop tools has a way to handle it. Claude Fable 5 has that training. Its vision gains go further than problem images: on dense technical images, web applications, and detailed screenshots, Claude Fable 5 is substantially more accurate than Claude Opus 4.8, often with a lower count of output tokens.